**Q: I already answered company questions for another claude-for-legal plugin. Am I right that employment-legal can reuse those answers?**

You are. The plugins in anthropics/claude-for-legal share a company profile at `~/.claude/plugins/config/claude-for-legal/company-profile.md`. When that file exists, the `cold-start-interview` skill of `employment-legal` has Claude read it and show a one-line confirmation of your name, practice setting, company, industry and jurisdictions. You can say "update" to change it. Once you confirm, the company questions are skipped and the plugin-specific ones begin.

When the file is missing, Claude asks the company questions and writes the profile, following `references/company-profile-template.md` in the plugin root, so the other legal plugins can read it and skip those questions.